**Validating a thinking setting before deployment**

At a game studio, each dialogue pipeline has a config file that pairs a Claude model with a thinking type, such as `adaptive`. Rafael reviews these pairs by eye before every release and wants a script to do it.

The script can call the Get a Model endpoint of the Claude Models API, `GET /v1/models/{model_id}`. In its example response, `capabilities.thinking` has an overall `supported` flag and a `types` object with four entries: `adaptive`, `between_tools`, `disabled` and `enabled`. Each entry has its own `supported` flag.

```json
"thinking": {
  "supported": true,
  "types": {
    "adaptive": {"supported": true},
    "between_tools": {"supported": true},
    "disabled": {"supported": true},
    "enabled": {"supported": true}
  }
}
```

The per-type flags are nested one level down, under `types`. For a pipeline set to `adaptive`, Rafael's script therefore reads `capabilities.thinking.types.adaptive.supported`.